**Planning questions for an always-on agent on Claude Managed Agents**

These questions follow William Hu's Claude Platform guide "Building always-on agents" (November 13, 2026). In its terms, a run is a single period of work, and a session is the transcript of messages and tool calls that a run works inside.

*Does the agent have to work continuously?*
No. Hu explains that the sense of an agent being always on comes from repetition: the runs are each brief, and the cycle that links them continues indefinitely. The agent sleeps between runs.

*Which parts does Claude Managed Agents already supply?*
Schedules, memory, permissions, and the session and run are built in.

*Which parts are left to the developer?*
Three parts remain: follow-up timers, the event inbox and the outbox. A follow-up timer is one that a run sets so that the agent wakes again later. The event inbox is a durable list that event sources write to, so that a single worker can start runs without losing or duplicating events. The outbox is a table where outgoing messages wait until a dispatcher delivers them.

*Does scheduled work need to pass through the inbox?*
On Claude Managed Agents it does not. When a scheduled deployment fires, it starts a session directly, and the event inbox is not on that path.

*Is a formal outbox always needed?*
The guide says that most always-on agents can get by with a "send" tool that delivers the message directly to the user. A formal outbox is needed only to pace the agent's messages or to let it recover from errors. When one is needed in a Claude Managed Agents build, the developer builds it.